**Q: I put `output_config` on a system message and got "Extra inputs are not permitted". Missing a flag?**

Probably. Changing effort mid-conversation in the Claude Messages API, known as per-message effort, requires the beta header `mid-conversation-output-config-2026-07-01`. Beta headers unlock experimental features and new model capabilities before they join the standard API. Without this one, you get a 400 error reading `messages.N.output_config: Extra inputs are not permitted`, where `N` is the system message's index. In the Python SDK, pass the value through `betas`:

```python
client = anthropic.Anthropic()

response = client.beta.messages.create(
    model="claude-opus-5-6",
    max_tokens=4096,
    output_config={"effort": "high"},
    messages=[
        {"role": "user", "content": "Name three SQL databases."},
        {"role": "assistant", "content": "SQLite, PostgreSQL, MySQL."},
        {"role": "system", "content": [], "output_config": {"effort": "low"}},
        {"role": "user", "content": "Sort them in reverse order."},
    ],
    betas=["mid-conversation-output-config-2026-07-01"],
)
```

On Amazon Bedrock, an unsupported model also returns `Extra inputs are not permitted`.